After a fitness-app company locked down outbound traffic and added a rule for one remote tool server, Claude lost access to a second server running right beside the connector pods in the same namespace.

This follows from how the egress policy works in the Helm chart for a Claude Enterprise MCP tunnel. A default rule allows pods in the release's namespace, but the first entry under `networkPolicy.egress.mcpServers` ends that rule. Once you list one MCP server, list them all, including those in the release's own namespace. An entry selects a server either by labels and namespace or by CIDR, with a port:

```yaml
networkPolicy:
  egress:
    enabled: true
    mcpServers:
      - {labels: {app: docs-mcp}, namespace: mcp-tunnel, port: 8080}
      - {cidr: 10.0.12.7/32, port: 9000}
```

The first entry restores the neighboring server, and the second covers the remote one.